With more than one M5Stack device connected, the m5-onboard skill in the cwc-makers plugin has Claude ask the user which port to target instead of guessing. The tooling behaves alike: leaving out `--port` triggers automatic selection, which ignores Bluetooth-serial ports and asks when it finds multiple candidates. It looks for a CH9102/CP210x UART bridge on older boards or a native-USB ESP32-S3, named `COMx` on Windows, `/dev/ttyACM*` on Linux and `/dev/cu.usbmodem*` on macOS. The script that makes this choice is `detect.py`.